**Q: Does a message thread mean Claude only has to process my newest message?**

No. On the Claude API, a message thread changes what your client uploads: each call after a conversation's first sends only its new messages. The model still reads the whole conversation, and the thread caches nothing.

Sparing the model from reprocessing the prefix is the job of prompt caching, so keep caching in place and treat the thread as an addition to it. The same applies to testing. When you compare threaded requests with unthreaded ones, leave caching on in both versions, so that the difference you see comes from the thread and not from a change in caching.